# From product requirement to toolset: three translations

A product manager describes what an assistant may do, and a developer turns that sentence into an `mcp_toolset`, the `tools` entry that controls one remote Model Context Protocol server's tools in the Claude Messages API's MCP connector (beta). All three cases use a server named `google-calendar-mcp`.

## "The assistant can use whatever the calendar offers"

Leave out `default_config` and `configs`. System defaults then govern every tool: `enabled` is `true`, and `defer_loading` is `false`, so no description is held back from the model.

```json
{"type": "mcp_toolset", "mcp_server_name": "google-calendar-mcp"}
```

## "It may look up events and book new ones, and nothing else"

The words "nothing else" call for an allowlist. It starts with all tools off and names the exceptions.

```json
{
  "type": "mcp_toolset",
  "mcp_server_name": "google-calendar-mcp",
  "default_config": {"enabled": false},
  "configs": {
    "search_events": {"enabled": true},
    "create_event": {"enabled": true}
  }
}
```

## "A person must approve before events are wiped or the calendar goes public"

Here a denylist fits. It starts from everything on, so `default_config` is unnecessary, and `configs` switches off the unwanted tools.

```json
{
  "type": "mcp_toolset",
  "mcp_server_name": "google-calendar-mcp",
  "configs": {
    "delete_all_events": {"enabled": false},
    "share_calendar_publicly": {"enabled": false}
  }
}
```

Denylisting write or destructive tools is the recommended approach when a human confirmation step should precede state changes, and also when the assistant is meant to be read-only.

## Telling the last two apart

Ask what should happen to a tool that the requirement never mentions. Under the allowlist it is disabled through `default_config`. Under the denylist it is enabled through the system default.